# Worked example: a math solver on Claude Opus 4.6

A developer wants Claude Opus 4.6 to solve percentage problems with fewer mistakes. Two prompt techniques apply. Worked examples guide how Claude approaches similar problems in its thinking blocks, provided each is laid out as a problem, a method, and an expected answer. A self-check instruction catches errors reliably, and math and coding are where it helps most.

The Python SDK request below combines both. One example is shown for brevity, and a multishot prompt would include several in the same layout.

```python
prompt = """Problem: A $40 item is discounted by 25%. What is the new price?
Method: Multiply the price by one minus the discount rate.
Expected answer: $30

Now solve: After a 20% discount, an item costs $64. What was the original price?
Before you finish, verify your answer against the stated discounted price."""

client = anthropic.Anthropic()

client.messages.create(
    model="claude-opus-4-6",
    max_tokens=16000,
    thinking={"type": "enabled", "budget_tokens": 10000},
    messages=[{"role": "user", "content": prompt}],
)
```

The `thinking` argument here selects extended thinking, where the caller supplies the budget. The Claude API still accepts this form on Claude Opus 4.6, Claude Sonnet 4.6, and Claude Mythos Preview, although it is deprecated on the two Claude 4.6 models.

The developer should consider switching to adaptive thinking, `thinking={"type": "adaptive"}`, which leaves the amount of reasoning to Claude. Anthropic's evaluations found that it reliably outperforms extended thinking.